**Q: As I understand it, admins decide whether things made in Claude can be shared outside the company. Correct? What else changed for teams?**

Correct. According to Anthropic's October 8, 2026 announcement, slides, designs, dashboards, and animations made in Claude can be shared with people outside your organization, or with anyone who has the link, if your admin allows it. Admins also choose which artifact templates their organization uses, and Claude Artifacts now support CMEK (customer-managed encryption keys). For collaboration, your team and Claude can work on the same doc, deck, design, or dashboard.